**An in-flight model request is not cut off at the cap**

A model request admitted while a Claude Managed Agents session (beta) is still under its budget runs to completion, even if it pushes spending over the line. Only afterward, before their next requests, do the session's threads pause. This explains a result such as 53 cents recorded against a 50-cent limit, which reflects normal behavior and no fault in billing. The cause is that enforcement falls between model requests, so the recorded `list_cost` can land a fraction beyond the `max_list_cost` cap.